**Branchline ships just a single hook, correct?**

Correct, going by its Claude marketplace listing. Under "What’s included," the page for Branchline names one component, `register.tsx`, and labels its type as Hook. Nothing else appears in that list. Branchline itself is the Claude plugin for viewing a repository's Git history live beside the chat, with a branch graph showing tags and HEAD, each branch's standing against main, and the merged branches that can go. The listing is at claude.com/marketplace/plugins/branchline.